A construction firm's developer wrote a setup script that runs once, assigns Claude's settings to each job-site Slack channel, and never looks again. He reasons that locking out manual edits makes a second pass pointless.

That reasoning has a gap. Claude Tag read-only mode, which belongs to the Claude Tag API (beta, Claude Enterprise organizations only), refuses many changes that people make in claude.ai and Slack, but it allows others. An allowed change can replace what the script set through the API, because the later change wins. For example, `reply_mode` remains editable by hand, so a site manager's edit on Tuesday can replace the value the script wrote on Monday.

If the mode is off, the exposure is wider: people can replace any Claude Tag setting or Bundle attachment. The script's values should be treated as replaceable in both states.